**Ordering the migration tickets: where does data retention go?**

*I'm sequencing our Claude Opus 5 to Claude Fable 5.2 work. We have an older zero data retention arrangement, and I put "sort out retention" last. Reasonable?*

Move it to the top. For an organization on legacy zero data retention (Legacy ZDR), the first step is either enabling 30-day data retention for the workspace or confirming eligibility with your Anthropic account team. Claude Opus 5 is available under Legacy ZDR, but Claude Fable 5.2 requires 30-day retention and isn't offered under Legacy ZDR unless Anthropic expressly authorizes it. On the Claude API, a Claude Fable 5.2 request from an organization or workspace without 30-day retention returns a 400 `invalid_request_error`, which would block testing of every other ticket on your list.